**Q: output style in a Claude Code plugin: where does the file go, and what will users see it called?**

It goes in `output-styles/<name>.md` inside the plugin. Write it in the custom output style format, with `name` and `description` in the frontmatter. Users find it in the `/output-style` picker, the same one that lists their own styles, under the namespaced label `<plugin>:<name>`. For example, a style named `terse` in a plugin called `my-plugin` appears as `my-plugin:terse`. The related manifest key is `outputStyles` in `.claude-plugin/plugin.json`. When you set it, it replaces the `output-styles/` folder scan, so Claude Code uses the key and no longer scans that folder.